**So the statutes in a `research-start` roadmap are only probable matches that I still have to check?**

That's right. For statutory starting points, the `research-start` skill in Anthropic's legal-clinic plugin tells Claude to list statutes that are likely relevant and to state explicitly that they are likely, not confirmed. In the skill's sample output, the list is headed "Likely relevant statutes" and marked "UNVERIFIED — confirm currency and applicability". The list ends with this reminder to the student:

```
[VERIFY each citation is current and correct — codes get renumbered]
```

Renumbering is the stated reason to confirm each citation yourself.